**I've already planned for hooks, MCP servers and Claude's file tools. Can any actual shell commands still slip past our Claude Code sandboxing policy?**

Yes, three cases can fall outside the limits of a Bash sandboxing policy, which is your managed restriction on the files, hosts, and credentials that Claude's shell commands can reach. First, a command that matches an `excludedCommands` entry can run unsandboxed, whether you or a developer added the entry. Second, anything a developer types after `!` runs unsandboxed in most sessions. Third, in an Anthropic-hosted environment, Claude Code can start while sandboxing dependencies are missing, and in that state it runs commands without the sandbox. Review these three in addition to the tools and programs you've already covered.